**Running the `setup` service with `API_TOKEN`**

`setup` is the Docker Compose service that runs the setup component of a Claude Enterprise MCP tunnel. With the setup token option, it writes its certificate authority (CA) and the proxy's server certificate to `data/`, and it keeps any CA that it finds there. It adds the CA through the tunnel certificate API, which is in beta. Run this from the deployment directory and paste the setup token when prompted:

```bash
(
  printf 'Setup token: '; read -rs API_TOKEN; echo
  export API_TOKEN
  docker compose run --rm -T -e API_TOKEN setup </dev/null
)
```